**The "Raise the organization's spend cap" check in Claude for Government**

**Raise the organization's spend cap** is a check on the Claude for Government Readiness page. An unfinished status means that a tenant administrator has set a spend cap on the organization that is too low to cover a request. Every request from a user on a self-managed tier is refused until the cap is raised or cleared. Only a tenant administrator can change caps.